Calling Claude on Google Vertex AI as an impersonated service account starts with building the credential in JavaScript or TypeScript. This example names the account in `targetPrincipal`, sets `lifetime` to 30, leaves `delegates` empty and lists the cloud-platform scope:

```js
const authClient = new Impersonated({
  sourceClient: await new GoogleAuth().getClient(),
  targetPrincipal: 'impersonated-account@projectID.iam.gserviceaccount.com',
  lifetime: 30,
  delegates: [],
  targetScopes: ['https://www.googleapis.com/auth/cloud-platform'],
});
```

Both classes used here, `GoogleAuth` and `Impersonated`, are imported from `google-auth-library`. The resulting object is passed as the `authClient` option of `AnthropicVertex` in `@anthropic-ai/vertex-sdk`.